While a call to the advisor model is pending, the Claude API's beta advisor tool has to stay in the request's `tools` array. A call is pending when the history has the advisor's `server_tool_use` block but no `advisor_tool_result` for it, as can happen after `stop_reason: "pause_turn"`. That block needs a tool definition in order to run, so a resume request that omits the advisor tool is rejected with HTTP 400 and the error type `invalid_request_error`.